**`stop_reason` decides when client tools run**

`stop_reason` tells an application when to run client tool calls on a Claude API request with Resumable Messages (beta header `resumption-2026-10-08`): the calls run once its value is `tool_use`. A pause isn't that moment. As long as the turn is paused, each complete `tool_use` block is sent back with the other complete blocks, and no `tool_result` accompanies it. A pause can also land inside a tool call, and such an incomplete call must be neither parsed nor run.